# Worked Example: A Prompt Edit That Scheduled Runs Ignore

A developer has deployed the Sentry triage quickstart from Anthropic's claude-quickstarts repository. In Claude Managed Agents, a deployment packages an agent, an environment, a vault and an initial user message together with a cron schedule. Sessions start on Anthropic infrastructure by themselves, and once `deploy.py` has run, no process stays on the developer's machine.

**The change.** The developer edits the agent's prompt and updates the agent, which writes a new agent version.

**The observation.** A session started by hand follows the new prompt. The next scheduled run follows the old one.

**The cause.** Manually started sessions use the latest agent version. A deployment holds on to the version it pinned at create time, so a prompt edit alone never reaches scheduled runs.

**The fix.** The developer re-runs the setup script:

```bash
./agents/setup.sh
```

The script handles both halves of the job. First, `ant apply` publishes the change. Then, provided `.env` has a deployment ID, setup runs `deploy.py`, which calls `deployments.update` with the bare agent ID. A bare agent ID means "latest version", so the deployment is re-pinned.

**A second change.** Later, the developer points the agent at a different project by changing `sentry-config.json`. The same re-run covers this case. A deployment also retains the environment ID, `vault_ids` and first message it was created with, and the `deployments.update` call sends all three again. The resend matters after any change to the org or project in `sentry-config.json`, and also after recreating a vault or an environment.